Claude sometimes reports that it can't find a course or tutorial that is visible on academy.claude.com. Two remedies apply: search again with a broader keyword, or paste the page's URL and have Claude read it directly. A recently published page may be missing for a short time because the search index behind the Claude Academy connector is refreshed with each site release, and only English pages are searched.